**SEP-2468's case for comparing an unadvertised `iss`**

SEP-2468, a Model Context Protocol (MCP) proposal from 2026-03-25, has clients compare an `iss` (issuer) parameter even when the authorization server has not advertised support for it, and argues that this is not a security relaxation. The issuer a client records always comes from a metadata document it has already validated per RFC 8414 §3.3, so the comparison runs against an authentic baseline. Authorization servers also often begin emitting `iss` before their metadata is updated, and discarding responses in that window would reject legitimate flows without any security benefit.